To cut latency, the developer of a theater box-office assistant caches the approval address for a day and reuses it whenever a venue manager presses the button to take over Claude charges. A manager who comes back after lunch can't use it.

The cache is the cause. In Linked billing, a Claude Platform OAuth beta feature, the approval URL carries a `request_uri`. Your back end gets that value by sending a pushed authorization request, a POST to `https://auth.claude.com/v1/oauth/par` that holds the approval's details. A `request_uri` works once, and it expires after 10 minutes.

Remove the cache and tie the request to the click. Each time the manager clicks the link button, send a new pushed authorization request, take the `request_uri` from its response, and redirect the browser to `https://auth.claude.com/oauth/authorize` with that value and your `client_id`. Behavior can change while the service is in beta.